**The `Invalid skill name` error in the TypeScript Agent SDK**

`Invalid skill name` begins an `Error` thrown by the TypeScript Claude Agent SDK, version 0.3.221 and later, for a bad entry in the `skills` list. That list names the Agent Skills Claude can invoke. The message states the rule the entry broke, and `query()` throws it before starting the Claude Code process. Versions before 0.3.221 didn't run the check. Passing these options:

```typescript
const options = { skills: ["docs:*"] };
```

throws:

```text
Invalid skill name "docs:*": wildcard-suffix names are not allowed; list each skill by its exact name.
```